`Bash(NODE_ENV*)` is an example of a shell allow rule that names a variable. An allow rule lets matching commands run without an approval prompt. In Claude Desktop v5.11492.5 (2026-11-13), some rules of this kind stopped matching in Code sessions, so the commands they had covered asked for approval. The change was reported for some rules that name a variable, not for all of them.